A developer at a bike rental company wrote a booking lookup that, on failure, returns the text "nothing came back" as an ordinary result. Nothing in that response tells Claude that the call failed or what to do next.

Custom tools in the Claude Agent SDK have a flag for this. The handler catches the error and sets `isError: true` (TypeScript) or `"is_error": True` (Python) on its result. The flag marks the result as a failed call rather than odd-looking data, and Claude reads the message the developer composed. That message can say what a raw exception can't, such as which request failed or what to try instead:

```python
return {
    "content": [
        {
            "type": "text",
            "text": "Booking lookup by ID failed. Try searching by customer name.",
        }
    ],
    "is_error": True,
}
```